Ingrid builds integrations for a logistics firm. Her checking script matters only when Claude Code calls `curl`, but it currently runs ahead of every shell command, down to directory listings. She also isn't sure that a colleague's copy is active at all.

The script is a PreToolUse hook, code that Claude Code runs before a tool call, and its configuration has two levels of filtering. The `matcher` picks the tool to watch, such as `Bash`. An optional `if` field on the hook narrows it to a specific command:

```json
{
  "hooks": {
    "PreToolUse": [
      {
        "matcher": "Bash",
        "hooks": [
          {
            "type": "command",
            "if": "Bash(curl *)",
            "command": "${CLAUDE_PROJECT_DIR}/.claude/hooks/check-curl.sh",
            "args": []
          }
        ]
      }
    ]
  }
}
```

For her second doubt, the colleague runs the `/hooks` command in Claude Code, which checks that the hook is registered.